Correcting a cost code on a Claude project midway through the work won't move the spend already recorded, which remains under the tag that was in place when the usage happened. A roughly two-hour delay also applies, and activity within it may land under the old tag or none. Both behaviors come from how project tags work in the beta on Claude Enterprise plans. Tagging a project ahead of the first work avoids leaving early spend uncounted for that code.